**No Safety Cases in view? Audit your access setup**

Say you have written a job that fetches your organization's Safety Cases, and the list request is rejected. Note the status code. If it is 404, 403, or 401, compare what you configured with what the Safety Cases API requires, leaving no step unchecked. The steps to compare against are the ones under "Get access".